Editors at a technology-almanac publisher run a Python job that asks Claude for a yearly research roundup, and occasionally the output stops before any conclusion.

The Claude API runs web search in a server-side loop and may pause a long-running turn with `stop_reason` set to `pause_turn`. With the Python SDK, the job resends the original question plus the paused content as an assistant message, keeping the same tools:

```python
client = anthropic.Anthropic()
tools = [{"type": "web_search_20250305", "name": "web_search", "max_uses": 10}]
question = {"role": "user", "content": "Find quantum computing breakthroughs in 2025"}

response = client.messages.create(
    model="claude-opus-5-6", max_tokens=4096, messages=[question], tools=tools
)

if response.stop_reason == "pause_turn":
    messages = [question, {"role": "assistant", "content": response.content}]
    continuation = client.messages.create(
        model="claude-opus-5-6", max_tokens=4096, messages=messages, tools=tools
    )
```

This handles one pause. The continuation can pause too, so production code checks again in a capped loop. Requests that enable the beta Resumable Messages feature continue with a resumption token instead.